A board-game café runs a rules helper on Claude Sonnet 4.5. It starts each ruling with developer-written words in a final `assistant` message, known as a prefill. The developer knows that Claude 4.5 models allow prefills, yet requests on an Anthropic-operated platform all fail, even after the prefill is removed.

Retirement is the cause. Claude 4.5 and earlier models take a prefill through the Messages API only while the model isn't retired on the platform serving the request, and a retired model fails every request. On Anthropic-operated platforms, Claude Sonnet 4.5 is retired and Claude Opus 4.5 is deprecated. Partner-operated platforms set retirement schedules of their own, so a model's status there has to be checked separately.

The Model deprecations page shows each model's status, retirement dates and recommended replacements. The replacements recommended for these two models don't accept a prefill.